**Role ID in the settings, secret ID in a file**

When self-hosted Claude Managed Agents keeps credential secrets in HashiCorp Vault, the server's identity needs the policy from `iam/hashicorp-vault-policy.hcl` attached, with the placeholders filled in. The server also has to log in. One method pairs a role ID, kept in the settings file, with a secret ID that the server loads from a path such as `/run/vault/secret-id`. That method is AppRole, configured as `approle`:

```yaml
secret_store:
  type: hashicorp_vault
  address: https://vault.internal:8200
  prefix: cma-server/prod/
  approle:
    role_id: <role-id>
    secret_id_file: /run/vault/secret-id
```